Receiving a 403 doesn't establish that your request hook acted, since that status can come from Anthropic's check as well. To verify the hook, the executable that the self-hosted Agent Proxy in Claude Code runs ahead of that check, pick a safe target such as a nonexistent path. Have a session send it a single request that the hook should block or answer. The evidence is in the proxy's log: a `reason` of `block` or `respond` on that request's `agent_proxy_hook_answered` line.